**Can administrators hide the `/plugin` command in Claude Code?**

*Q: I'd like `/plugin` gone entirely so developers use only what we hand them. What's the setting?*

No managed settings key disables or hides `/plugin`. The closest you can get combines three controls: an allowlist that names only your marketplace, managed `enabledPlugins` entries for the plugins you supply, and `disableSideloadFlags`.

```json
{
  "strictKnownMarketplaces": [
    { "source": "github", "repo": "your-org/your-marketplace" }
  ],
  "extraKnownMarketplaces": {
    "your-marketplace": {
      "source": { "source": "github", "repo": "your-org/your-marketplace" }
    }
  },
  "enabledPlugins": { "code-formatter@your-marketplace": true },
  "disableSideloadFlags": true
}
```

The `extraKnownMarketplaces` entry is there because the allowlist registers nothing by itself. Developers still see the command, but adding a source outside the list fails with `is blocked by enterprise policy`. Without a `{ "source": "skills-dir" }` allowlist entry, skills-directory plugins stop loading.